The `<competitor>` block in Anthropic's market-intelligence prompt appears only once, yet it defines the layout for every company Claude is asked to analyze:

```text
<competitor>
  <name>Rival Inc</name>
  <overview>A 50-word summary.</overview>
  <swot>
    <strengths>- Bullet points</strengths>
    <weaknesses>- Bullet points</weaknesses>
    <opportunities>- Bullet points</opportunities>
    <threats>- Bullet points</threats>
  </swot>
  <strategy>A 30-word strategic response.</strategy>
</competitor>
```

The prompt then names two companies, AcmeGiant and AcmeDataCo. The published sample reply holds two blocks, one per company, each with a name, an overview, the nested SWOT analysis (strengths, weaknesses, opportunities, threats) and a strategy.